Pausing, on a self-hosted Claude Managed Agents server, is how you stop an agent that has strayed from its task when you don't yet know the cause. It interrupts the sessions that the agent has running, and the server refuses new work for that agent until you unpause it. The action has a firm limit: it can't stop a compromised sandbox, so stopping the sandbox yourself may be a second, separate step. It also has a cost, because it ends the sandboxes of the agent's sessions, idle ones included.